**What clears the way to retire the old signer of an MCP tunnel certificate?**

A successful tool call, made at the right moment. On a Claude Enterprise MCP tunnel that runs with your own server certificate, that moment arrives once every install, whether a Helm cluster or a Docker Compose host, is serving the certificate issued by the new certificate authority (CA). Until the call passes, leave the old CA active, because revoking it cuts off any install that depends on it. The procedure for replacing the CA of your server certificate names this check "Test the tunnel".